A finding in a Claude Security scan can be marked `high` certainty only when the verification panel voted for it unanimously. Two steps enforce that limit in the Claude Security plugin for Claude Code: the workflow downgrades any `high` that lacks a unanimous vote, and the script `render_report.py` brings the value back down should the report writer bump it up. Doubt about a finding is kept out of its severity rating and expressed as `low`, `medium` or `high` in the `confidence` field.